**Giving Claude a hint for each parameter, including optional ones**

An optional parameter with no hint is one of the loose patterns an MCP tool author is advised to replace. The suggested form adds a note, here about the default:

```typescript
.optional().describe("Defaults to the caller's workspace")
```

The same treatment applies to required parameters, since whatever is passed to `.describe()` becomes part of the schema shown to Claude. "Describe every parameter" is how the rule is worded in the tool-design reference of the `build-mcp-server` skill, which belongs to the `mcp-server-dev` plugin.